**Inbound `TRACEPARENT` and `TRACESTATE` in Claude Code**

`TRACEPARENT` and `TRACESTATE` are environment variables that carry W3C trace context into Claude Code's beta tracing. In Agent SDK sessions and non-interactive sessions started with `claude -p`, Claude Code reads them from its own environment when it starts each interaction span. An embedding process can therefore pass in its active context, and `claude_code.interaction` becomes a child of the caller's span. Interactive sessions ignore inbound `TRACEPARENT`, which avoids inheriting ambient values from CI or container environments.